Users who have not picked a model yet can be started on the default model's 1M-context variant in a third-party (3P) Claude Desktop deployment. The condition is that the deployment marks or reports the model as 1M-capable, which also covers auto-discovered models. Anyone with a saved selection keeps it untouched. The switch for this behavior is `modelPrefer1mContext`: it has to be set to `true`, since `false` is its default. It was introduced on 2026-08-11 in v1.28929.0.